# Questions about private marketplaces for Claude Cowork plugins

**I built a Claude Cowork plugin. What is the recommended way to share it inside a larger company?**
Use your organization's private marketplace. It is a catalog of plugins that the company has approved, and it is managed by an admin.

**Does every organization have one?**
No. Your route depends on what your admin has set up. In some organizations the marketplace is running and there is a clear owner to hand things to. In others it has not been set up yet.

**Do I publish the plugin myself?**
In practice, distribution is a hand-off. You take the plugin to the person who owns the marketplace for your organization, and they publish it.

**Who is that person likely to be?**
It varies. Team leads, enablement or operations owners, and IT are all possibilities.

**What if I have no idea who to ask?**
Then identifying that person is your real next step. You need to know who in your organization could get a plugin onto the marketplace before the plugin can reach colleagues that way.

**Will publishing force the plugin on all my colleagues?**
Only one of the three publishing options keeps a plugin on for everyone, and that is Required. The marketplace owner can instead pick Available to install, which lists the plugin in the company Directory and leaves each person to install it if they want it. The remaining option, Installed by default, installs it for everyone but lets people turn it off.